To prevent a Zoom webhook from being retried, the receiving endpoint should respond with HTTP 200, even when its own processing of the event has hit an error. To support audit, debugging and compliance, it should also store a log of every event. These two recommendations come from the best-practices list in "Meeting Details with Event Subscription", a guide in the partner-built Zoom plugin for Claude.